**How to get a human schedule and visible progress from a Claude Opus 5.6 planning assistant**

This guide is for a tool that uses the Claude API and Claude Opus 5.6 to draft project plans for an engineering team.

**1. Ask for the timeline.** Claude Opus 5.6 might produce a plan with no dates and no waiting periods, even for something like a staged rollout. Put the request in the prompt.

**2. Name the workers.** The model's estimate for an assigned task usually presumes that the model is the one doing it. Say who will really do the work:

```text
Plan the rollout of our new billing service. Include a timeline with
waiting periods between stages. Three engineers will do the work.
```

**3. Expect an occasional remark about speed.** The model's rough time estimates rest on a brief note about its approximate writing speed, which the API inserts into the system prompt. Claude Opus 5.6 might quote that note or mention how fast it writes. Don't look for an off switch: no request parameter removes the note, and omitting your own system prompt doesn't either.

**4. Account for the note in limits, not in cost.** You pay nothing for the note's text. It is still counted against the context window and against a task budget if you use one.

**5. Show progress while the model works.** Set `display: "titles"` so that Claude Opus 5.6 can stream thinking titles, which are short labels describing what it is currently working on. Your interface can show them as status text. They replace the thinking summary, so plan the interface around titles alone. The feature is in beta on Claude 4 and later models.